**Requiring confirmation even under `bypassPermissions`**

An agent built with the Claude Agent SDK might run in `bypassPermissions` mode while certain tool calls still need sign-off from the `canUseTool` callback. That is possible because one kind of rule is evaluated ahead of the permission mode, right after deny rules, and routes each call it applies to into the callback. These are `ask` rules, and they are written in settings.json.